**A server lists an MCP extension with `{}` as its value. Does the empty object mean it's switched off?**

It means the reverse. In Model Context Protocol (MCP) revision `2026-07-28`, the `extensions` field of capabilities maps each extension identifier to a settings object, and an empty object signals that the extension is supported with no additional settings. An entry such as `"io.modelcontextprotocol/tasks": {}` therefore advertises support for the Tasks extension. What a non-empty object may contain depends on the extension, because each one specifies the schema of its own settings. The MCP Apps extension, for instance, can be advertised with a `mimeTypes` list:

```json
{
  "io.modelcontextprotocol/ui": {
    "mimeTypes": ["text/html;profile=mcp-app"]
  }
}
```